**Pointing `/mnt` somewhere else on macOS**

*For memory stores on a self-hosted Claude Managed Agents worker, is `/System/Volumes/Data/mnt` mandatory on a Mac? I'd like a different location, and I'm curious what's been tested.*

It isn't mandatory. That directory is one option for the target of the `/mnt` symbolic link, which macOS needs because its root volume is read-only. If you choose another location, edit the path in the `/etc/synthetic.conf` line so it points there. The standard line is added this way:

```bash
printf 'mnt\tSystem/Volumes/Data/mnt\n' | sudo tee -a /etc/synthetic.conf
```

Anthropic's testing of this beta setup covers `/System/Volumes/Data/mnt` only, and it was done on macOS 26.7.1 using the `ant` CLI worker.